`getMeetingDetails(meetingId)` is the function that the Zoom plugin's WebSocket example uses to retrieve a meeting's details. It appears in the guide "Retrieve Meeting Details and Subscribe to Events". After getting an OAuth access token from the example's `getAccessToken` helper, it sends a GET request to `https://api.zoom.us/v2/meetings/{meetingId}` with the header `Authorization: Bearer` followed by that token, then returns the response data.

```javascript
async function getMeetingDetails(meetingId) {
  const token = await getAccessToken();
  
  const response = await axios.get(
    `https://api.zoom.us/v2/meetings/${meetingId}`,
    { headers: { 'Authorization': `Bearer ${token}` } }
  );
  
  return response.data;
}
```